Priya runs operations at a logistics startup. A colleague has moved from engineering to finance, and Priya wants her internal tooling to change what that colleague can do in the company's Anthropic organization.

The Claude API has an endpoint for this job: Update User. It is called with `POST /v1/organizations/users/{user_id}`, and its purpose is to update a member's organization role. Priya's script puts the colleague's User ID in the path and sends the new role in a JSON body. Her company has a Console organization, so `billing` is an accepted value:

```json
{"role": "billing"}
```

The roles that Update User accepts depend on the organization type. Console and API organizations take `user`, `developer`, `billing` and `claude_code_user`, while Claude Enterprise organizations take `user` and `managed`. The `admin` role cannot be assigned through the API.